Before a product launch, a platform engineer tries to push her search MCP server to 4000 calls per second. The throughput flattens out while the server still looks relaxed, and she suspects the tool generating the traffic has run out of room.

That can happen: one Node process has a ceiling, so at high load the MCP Inspector itself can become the bottleneck instead of the server. The Inspector CLI's `--load-workers <n>` flag spreads a single load run over `n` generator processes.

```bash
mcp-inspector --cli https://example.com/mcp --method tools/call --tool-name search \
  --tool-arg query=mcp --load --load-concurrency 400 --load-rate 4000 \
  --load-duration 60 --load-workers 4
```

This command keeps 400 calls in flight at 4000 calls per second for 60 seconds, shared among four processes. The flag belongs to the CLI, works over HTTP and SSE only, and isn't available in mcpdo.